**What does an MCP server actually contribute to a conversation with a model?**

*I keep seeing "MCP server" mentioned and I can't tell what its job is.*

In the Model Context Protocol (MCP) specification, version 2026-07-28, the server is the party that supplies the basic building blocks for adding context to a language model. The specification calls these building blocks primitives. There are three of them: Prompts (pre-defined templates or instructions), Resources (structured data or content) and Tools (executable functions). Together they make rich interactions possible among clients, servers and language models. So when you ask what a server offers, the answer is expressed in these primitives: templates that guide the model, data that informs it, and functions it can call.